**Sample send-to-user tool and the model prompting guides**

The sample send-to-user tool, which lets Claude send the user a message during async tool work, appears in the Prompting Claude Fable 5 guide and isn't specific to Claude Fable 5. For Claude Opus 5.5 and Claude Sonnet 5.5, each model's prompting guide covers user-facing progress updates. A second aid is the text recommended for answering a wait call, `A result arrived.`, which also makes it likelier that the application receives Claude's reply or report. That text helps less on Claude Fable 5 than on the other models.